# Design Note: When an MCP Server Isn't Done Yet

## Context

Request and response suits short operations, but agentic workloads on the Model Context Protocol (MCP) need more. Jobs may run for minutes, servers may need to push messages, results may stream, and a caller may want to steer work while it is in flight. The MCP roadmap updated on 2026-11-16 groups these needs under its first priority area, Agentic Messaging Primitives, for which Core Maintainers Caitie McCaffrey, Clare Liguori and Peter Alexander are responsible.

## Problem

MCP already has several concepts for unfinished work: Tasks, `subscriptions/listen` and progress notifications. They are spread across multiple Working Groups. The danger is ending up with three separate answers to one question, with no shared lifecycle, no shared cancellation model and no shared error surface.

A second problem is cost. A client that learns about completion only by polling pays for repeated checks.

## Planned direction

- **Server-initiated events.** The Tasks & Events Working Group owns this deliverable, which covers channels and subscriptions for push delivery, webhooks included. Servers would be able to tell clients that asynchronous work has finished, without pure reliance on expensive client-side polling.
- **Composition review.** The Tasks & Events and Transports Working Groups carry this out together with the Agents Interest Group. Its purpose is to make primitives still in the making, such as Tasks and Triggers, compose cleanly with one another and fit concrete use cases.

## Status of Tasks

Tasks, specified in Specification Enhancement Proposal SEP-2663, is an extension and not yet part of the core protocol. Continued work on it is expected, with eventual inclusion in the core as the aim.

## Caveat

These items are roadmap plans rather than firm commitments, and they may change form or be deferred.